**I've always treated a 503 as "try again." Should I resend a plugin create that returned `registration_pending`?**

Don't resend it. With `POST /v1/organizations/plugins` in the Plugins API for Claude Enterprise organizations, a `503` with `registration_pending` means the plugin already exists and only its registration failed to complete. Take the ID from `details.plugin_id` and upload the same files as a version of that plugin. Versions are uploaded with `POST /v1/organizations/plugins/{plugin_id}/versions`.

Other `5xx` responses tell you less. After any of them the plugin might have been created, so your next step is to find out whether the upload was stored.